**`science` and `BetaAnalyticsScienceMetrics`**

`science` is the `BetaAnalyticsProductFilter` value for Claude Science in the Claude API's beta Analytics API. It comes with a caveat: use of the Claude Science plugin in chat and Cowork can be reported under `chat`, `cowork` or `chat_cowork_unified` instead. The last of these denotes Chat and Cowork unified, Cowork's features inside claude.ai chat. A related object, `BetaAnalyticsScienceMetrics`, holds Claude Science activity metrics for a single user on a given day.